# Worked Example: One Claude Cowork Task Across Three Devices

Priya has a Max plan and wants a sales summary built from spreadsheets in a folder on her laptop.

**9:00, laptop.** She opens the Claude Desktop app, with the folder connected, and describes the task. Desktop is the full Cowork experience, where Claude can also use her local files and browser. The session itself runs on Anthropic's servers and is saved to her Claude account.

**9:30, train.** Priya closes the laptop, and Claude continues in the background. On her phone she opens the same session, answers a question, and previews a draft file. Mobile handles this because desktop, web, and mobile all support starting, steering, and reviewing tasks, resuming a session from another surface, and previewing files that Claude creates. Connectors, skills and plugins, scheduled tasks, and projects work on all three as well.

**9:45, still on the train.** She asks Claude to read one more spreadsheet from the laptop folder, and it can't. Local file access from web or mobile goes through the Claude Desktop app, which has to be open on that machine. Local connectors (including plugins with local MCP servers), browser use, and computer use share this requirement.

**11:00, office computer.** At claude.ai she finds the same session and files, and reviews the result.

**Later.** Priya sets up a scheduled task that works from a connector that isn't local. Scheduled Cowork tasks run in the cloud, so it runs with none of her devices online and her laptop asleep.